A lawyer who needs a starting version of a contract, brief, memo, or filing can, according to a Claude Marketplace listing, ask a Claude-powered tool for a first draft of any legal document. The draft is said to be built from the firm's precedents and adjusted to the specific matter. This capability is the drafting feature of Harvey, a legal AI platform.